**Which dependencies do I add for the Spring AI MCP weather server in Java? We use Gradle on one project and Maven on another.**

The Spring AI Java Model Context Protocol (MCP) weather server needs two: `org.springframework.ai:spring-ai-starter-mcp-server` and `org.springframework:spring-web`. Gradle takes them as `implementation` lines:

```groovy
dependencies {
  implementation "org.springframework.ai:spring-ai-starter-mcp-server"
  implementation "org.springframework:spring-web"
}
```

Maven declares the same pair by groupId and artifactId:

```xml
<dependencies>
  <dependency>
    <groupId>org.springframework.ai</groupId>
    <artifactId>spring-ai-starter-mcp-server</artifactId>
  </dependency>
  <dependency>
    <groupId>org.springframework</groupId>
    <artifactId>spring-web</artifactId>
  </dependency>
</dependencies>
```

Note that the group IDs differ: the MCP server starter is under `org.springframework.ai`, and `spring-web` is under `org.springframework`. The project requires Java 17 or higher and Spring Boot 4.1.x or higher.